**How much bookkeeping does the drain loop need?**

*Queue consumers I've written always grow cleanup code and type switches. For a self-hosted Claude Managed Agents worker, what does `handle_item` already cover so that I don't duplicate it?*

Two things. `handle_item`, the SDK call that services one already-claimed work item, force-stops that item on its own. The poller therefore doesn't need to post a stop signal, and you run it with `auto_stop=False` (`autoStop: false` in TypeScript, `AutoStop: param.NewOpt(false)` in Go).

It also skips work items that aren't sessions, so a check on `work.data.type` has no place in the loop. What remains for your code is to iterate over the poller and call the handler for every item, forwarding the item's IDs, the environment key and its `secret`.